**When outreach-composer "learns my voice," what is it really looking at in my emails?**

It looks for specific traits that can be imitated. The outreach-composer skill, from Anthropic's Small Business plugin, has Claude extract these from the owner's writing samples:

- sentence length
- greeting and sign-off habits
- contractions
- whether the owner uses exclamation marks
- how direct the ask is
- what the owner calls their own product
- regionalisms
- things the owner never does

Together these traits make up the voice profile. The skill then has the profile saved so that every later run inherits it.